The Claude account connection is the first thing to check when Claude Tag (Claude in Slack) works in channels but fails in direct messages. One-to-one DMs run on the user's own Claude account, so that account has to be connected. To test it, send a DM to `@Claude`. If the account isn't connected, Claude prompts you to connect it.